**Deny is the default for an unattended client**

Denial is the right reply when a scheduled script drives a Claude Managed Agents (beta) session and a tool call pauses for confirmation with no person present to decide. Leaving the call unanswered makes it wait indefinitely, while allowing everything removes the check altogether, since a tool set to `always_ask` would then behave as if it were always allowed. The calls in question are the `agent.tool_use`, `agent.mcp_tool_use` and `agent.custom_tool_use` events whose `evaluated_permission` is `ask`.